Manual URL-encoding of project tags has one proper place in Usage and Cost Analytics API requests (beta header `analytics-usage-cost-2026-08-24`): a URL that you write yourself. In that URL, encode any value containing spaces or other special characters such as `+` or `&`, and encode a `+` or `=` that occurs in a key. With cURL, add the `-g` option so the brackets in `tags[claude_project][...]` go out as written. The SDK and the `ant` CLI encode keys and values on their own, so give them the plain text.